A bookstore chain wants store managers to see the plan up front when an agent reviews supplier agreements, not discover the steps as they happen. In Claude Managed Agents (beta), the plan arrives first. A workflow run executes a program the agent wrote to run many agents, and its opening event, `workflow_run.created`, lists the phases the workflow declares:

```json
"phases": [
  {"id": "wrph_01Kd3a1f3", "name": "Read the contracts", "description": "Reads each contract for the clause."},
  {"id": "wrph_01Kd3b7c9", "name": "Reconcile the findings", "description": null}
]
```

Save that list keyed by `id`. Later events such as `workflow_run.phase_started` refer to a phase only by `workflow_run_phase_id`, with no name. That value is one of the listed `id` values, but the API doesn't guarantee it, so the page needs a generic label for a miss. It must also accept a `null` description.